eDiscovery (electronic discovery) exports and data loss prevention reviews work from the conversation that took place in a cloud session. Claude Enterprise organizations, and no others, can pull that conversation from the Compliance API, where some products are covered in beta. The caller needs a session ID such as `cse_01WpQrStUvXyZaBcDeFgHjK6` and two headers: `x-api-key: $ANTHROPIC_COMPLIANCE_ACCESS_KEY` and `anthropic-version: 2026-10-21`. That Compliance Access Key must hold the `read:compliance_user_data` scope, and substituting an Admin API key, which starts with `sk-ant-admin01-`, produces a 403 Forbidden response. The request goes to `GET /v1/compliance/apps/sessions/remote/{session_id}/messages`.